A budget analyst can get Claude to read her calendar and mail, yet every attempt to pull a PowerPoint briefing from the team's shared site fails. The help desk confirms that the firewall allows only the Microsoft sign-in and Microsoft Graph hosts.

Those two hosts are not enough for files. The Microsoft 365 connector in Claude Desktop, used with Claude for Government, calls Microsoft directly from the member's device, and downloading OneDrive and SharePoint files also requires access to the Microsoft tenant's own SharePoint and OneDrive hosts. Office documents, such as Word and PowerPoint files, need one more entry: `*.svc.ms`. Microsoft lists that domain with its SharePoint and OneDrive endpoints for the Commercial and GCC, GCC-High and DoD clouds. For the analyst's briefing, the network team should allow both the tenant's SharePoint and OneDrive hosts and `*.svc.ms`.